**`subagent_type: "fork"` in Claude Code**

`subagent_type: "fork"` selects a forked subagent in Claude Code, Anthropic's agentic coding tool. A subagent is an agent that Claude spawns during a session, and a forked one inherits the full conversation along with the prompt cache. Version 2.1.232 turned subagent forking on by default.

```
subagent_type: "fork"
```

That release also changed where spawned agents run: in interactive sessions, agent spawns that are not agent-team teammates began running in the background by default.